A data engineer is about to let Claude script calls to her warehouse lookup tool and wants to know what such a call looks like from inside the script, so that she can read the generated code with confidence.

With Programmatic Tool Calling (PTC) on the Claude API, Claude writes code that invokes tools in the Code Execution environment. In the November 2025 Claude Cookbook example, `claude-sonnet-4-6` treated the `get_custom_budget` tool as an async Python function taking a dict of inputs, and parsed each result as JSON:

```python
budget_tasks = [
    get_custom_budget({'user_id': emp_id})
    for emp_id in exceeded_ids
]
budget_results = await asyncio.gather(*budget_tasks)

for i, emp_id in enumerate(exceeded_ids):
    budget_info = json.loads(budget_results[i])
```

Here `exceeded_ids` is a list of employee IDs. The script built one task per ID, awaited them together with `asyncio.gather`, and passed each result to `json.loads`.